The source-management skill of Anthropic's Enterprise Search plugin names six categories of searchable source, each written as a placeholder beginning with `~~`, and lists their key capabilities. ~~chat searches messages and reads channels and threads. ~~email searches messages and reads individual emails. ~~cloud storage searches files and fetches document contents. ~~project tracker offers task search and typeahead search. ~~CRM queries records (accounts, contacts, opportunities). ~~knowledge base provides semantic search and keyword search.